Dealers who want to send consumers emails and texts that reflect what those consumers are actually shopping for can have Claude write them in one of Cox Automotive's products. Accuracy is handled by checking vehicle information against the company's proprietary database, as Anthropic's case study describes. The product that combines this personalization with verification is VinSolutions CRM, Cox Automotive's customer relationship management platform.